**Q: New to this. What does a curl call that starts a dream on the Claude API look like?**

Send a JSON body with `inputs` and `model` to `https://api.anthropic.com/v1/dreams`. A dream is an asynchronous job that reorganizes a memory store using past sessions. The endpoint is in beta, so the `anthropic-beta: dreaming-2026-04-21` header is required.

```bash
curl https://api.anthropic.com/v1/dreams \
    -H 'Content-Type: application/json' \
    -H 'anthropic-version: 2026-10-21' \
    -H 'anthropic-beta: dreaming-2026-04-21' \
    -H "Authorization: Bearer $ANTHROPIC_API_KEY" \
    -d '{
          "inputs": [
            {"type": "memory_store", "memory_store_id": "memstore_..."},
            {"type": "sessions", "session_ids": ["sesn_..."]}
          ],
          "model": "MODEL_ID"
        }'
```

The API key goes in the `Authorization: Bearer` header. Replace the placeholders with your own IDs and a model that the Dreams guide lists as supported. `inputs` needs exactly one `memory_store` entry and exactly one `sessions` entry.